**What to tell a user when an MCP App download times out**

"Nothing was saved" is the wrong status for an MCP App, the interactive UI that an MCP server renders in Claude, to show after a timeout. Wording such as "The download couldn't be confirmed." is accurate, because the user may still go on to get the file. A timeout only means that the MCP Apps SDK stopped waiting for a result from `app.downloadFile` (`@modelcontextprotocol/ext-apps` 1.1.2 or later) and rejected with `Request timed out`. Claude sets no time limit of its own, so the **Download file** dialog can remain on screen with a functioning **Download** button.